**Q: I'm a tenant admin for Claude for Government, so I figured I could clear everything on the Readiness page myself. How do I add credits or bring a deactivated organization back?**

You can't do either one yourself. The Readiness page in the tenant admin portal lists what blocks your organizations from using Claude, and some of its steps belong to Anthropic alone. Adding credits and reactivating an organization are two examples. A blocked step may name who it is waiting on with a label like **Waiting on Anthropic**. For any step that only Anthropic can complete, the way to get it moving is to contact your Anthropic representative.